**Our deployment already exports `ANTHROPIC_API_KEY`. Is the `os.environ.get(...)` line in my Claude client setup doing anything useful, or can I delete it?**

You can delete it. When no `api_key` argument is given, the Anthropic Python SDK defaults to the value of the `ANTHROPIC_API_KEY` environment variable. These two constructions therefore use the same key:

```python
import os
from anthropic import Anthropic

# Explicit
client = Anthropic(api_key=os.environ.get("ANTHROPIC_API_KEY"))

# Relies on the default
client = Anthropic()
```

The explicit version simply spells out the default. As long as your process has `ANTHROPIC_API_KEY` set, `client = Anthropic()` is enough to start calling `client.messages.create(...)`.